**Looking for the switch that turns on token control**

New integrations sometimes search for a step that unlocks control over Claude's token spending. None is needed, because the feature is always on for supported models in both the Claude Messages API and Claude Managed Agents. The developer simply supplies a level. For a managed agent, that level is written on the agent's model object, or in the model override of a particular session, under the name `effort`. For a direct Messages API call, the same control is the request field `output_config.effort`.